**Auto mode on third-party providers: what the subagent safety check reads**

Auto mode in Claude Code runs a safety check on a subagent's actions. Claude Code 2.1.359, released January 5, 2027, widened what that check reads on third-party providers. When Claude messages a subagent that is still running, the check of that subagent's actions also reads what the user has typed since the subagent started. The change was stated for third-party providers and for the case where Claude sends the running subagent a message.